**Q: Three timestamps on each memory store item. What does each mean, and does archiving touch the "updated" one?**

In the Anthropic Terraform provider's `anthropic_beta_bedrock_memory_stores` data source, each entry in `items` has three read-only String attributes for time. `created_at` is when the memory store was created. `archived_at` is when it was archived, and it is null if the store hasn't been archived. `updated_at` is when the store was last changed.

Archiving does affect `updated_at`: archiving the store sets it too, but only the first time. Archived stores appear in the results only when the `include_archived` argument is true, since that argument defaults to false.